Luis is cleaning up unused Google Cloud identities and needs to know which ones his team's coding sessions still act as before he deletes any.

The Compliance API helps through `GET /v1/compliance/activities`, filtered to `ccr_agent_proxy_anthropic_oidc_token_exchanged`. These events record the Claude Code agent proxy exchanging an identity token for short-lived credentials in the organization's cloud. When `target` is "gcp", the `service_account` field gives the Google Cloud service account that the federated token was exchanged into, for example "example@example-project.iam.gserviceaccount.com".

The field is empty in two cases: when the federated token was used directly, and when the event belongs to another target such as "aws". Luis should therefore check `target` first. A "gcp" event with an empty `service_account` means direct use of the federated token, so his script should not flag it as missing data.